**Concurrent subagents, hedged requests: cost-neutral or not?**

Not neutral. In a Claude API application, both are paid latency levers, meaning that using either one adds to what a task costs. Treat them as purchases: state today's cost per task, add what the lever would cost according to its current live page, and see whether the sum fits your cost limit. That limit applies to the total cost per task rather than to each change, so under a "no extra cost" limit you can still try one of them paired with a saving, such as a smaller model or fewer output tokens. The pairing counts only if its measured total stays within the limit and eval quality holds.